**Q: Something puzzles me about the compile step of the Claude Code Migration Kit. If fixer agents are denied the compiler, how do they ever see new build results? Do I paste them in?**

You don't have to. With the denies in `.claude/settings.json` active, the standard transport in Step 4 is `scripts/build_daemon.sh`. The human starts it once, and from then on it reruns the build when the tree changes. Fixers consume its results from the numbered `migration/build-output-rN.txt` files. Manual relaying has been tried: in one early test a human passed along every build by hand, which the kit's README describes as "fine for a couple of rounds, not for fifty."